A purchasing lead brings a spreadsheet comparing fastener suppliers to a meeting. The totals come out of a formula, so she presents them as objective. A colleague asks who decided that price should count for as much as it does, and she realizes it was settled in a conversation.

The trade-study-report skill in the Claude for Manufacturing plugin addresses this directly. In its view, a weighted total in a trade study (a comparison of options scored on weighted criteria) looks objective but is arithmetic on numbers someone typed in. The weights are "a judgment call dressed up as a fact." Its illustration: somebody in a room decided cost was 30% and weight was 25%, and a different reasonable person in the same room might have said 28 and 27. The skill therefore has Claude treat weights with suspicion and vary them in a sensitivity analysis.